Building an internal review tool, Hana wants to jump from an exported Claude Code event to the matching message saved on disk. She currently compares timestamps by hand.

Claude Code's OpenTelemetry events carry `message.uuid`, the UUID of the message as persisted in the session transcript, meaning the `~/.claude/projects/*/*.jsonl` files. It is present on `assistant_response`, on `api_response_body` (Claude Code v2.1.274 or later), and on `user_prompt`. Command dispatches are the exception on `user_prompt`, because they can produce zero or many messages.

On `api_response_body`, and on an `assistant_response` event without a `tool_use_id`, the value identifies the response's final transcript entry. The next turn's `parentUuid` chains from that entry, which lets Hana follow one turn into the next.

The transcript format is internal to Claude Code and changes between versions, so her tool can break on any release.